**`status` and `health` on a Linear `Project`**

`status` on a Linear project has a `name` and a `type`, and `status.type` takes one of six values: `backlog`, `planned`, `started`, `paused`, `completed` or `canceled`. `health` is a separate field with three values: `onTrack`, `atRisk` or `offTrack`. According to the linear-api skill reference in Anthropic's claude-tag-plugins repository, the old string field `state` is deprecated on the `Project` type of the Linear GraphQL API, and `status` should be used.

```graphql
project { id name status { name type } health }
```